RSA and ECDSA are both accepted for the key of a server certificate that you issue for a Claude Enterprise MCP tunnel, each with a condition. An RSA key must be 2,048 bits or larger. An ECDSA key must be on one of three named curves: P-256, P-384, or P-521. The rule applies only when you issue the server certificate yourself.